Adding Zoom Phone users in bulk and giving them calling plans involves several APIs: Batch add users, Update multiple users' properties in batch, List calling plans and Assign calling plan to a user. A user's plan can be changed with Update user's calling plan or removed with Unassign user's calling plan, and plans can also go to a common area or a Zoom Room. According to the Zoom plugin's scope reference in Anthropic's knowledge-work-plugins repository, all of these fall under the classic scope `phone:master`, which covers sub accounts.